A bakery chain's recipe-scaling assistant works out batch conversions at high effort and then answers quick "how many trays?" questions. The product owner asks whether lowering the effort mid-chat is a standard part of the Claude API.

It is not yet standard. Per-message effort, which sets a new effort level for later turns while the cached prefix still matches, is a beta capability of the Messages API. It has beta status on every platform that lists it and works only on select models, such as Claude Opus 5.6 on the Claude API. In the Python SDK, call `client.beta.messages.create` with `betas=["mid-conversation-output-config-2026-07-01"]` and add this message:

```python
{"role": "system", "content": [], "output_config": {"effort": "low"}}
```

Leave the top-level `output_config` value unchanged. A request without the beta value, or to a model without support, returns a 400 error.